**Short-lived bearer tokens for workload authorization grants**

A short-lived bearer token is the access token to issue when a self-hosted Claude Managed Agents deployment presents a valid workload authorization grant, its signed JWT request on behalf of an agent. The authorization server gives each token an audience that only the MCP server in the request's `resource` parameter accepts. It doesn't issue a refresh token with it.